**Briefing: what counts as a successful Claude Cowork deployment**

*The standard.* Anthropic's guide "Deploying Claude across your organization" sets aside uniform tooling as the measure of a Claude Cowork rollout. It states: "You don't need every employee using the same plugins to call a deployment successful." Plugins are a means of customizing Claude Cowork, and the guide allows that employees may differ in which ones they use. Two conditions take the place of uniformity. Every employee needs to be more productive than they are today, and there needs to be a clear path to the next rung of the adoption ladder, the guide's image for adoption that advances in stages.

*The experience it draws on.* According to Anthropic, the teams described in the guide did not transform how they work in a single step. Each one took a step and then kept going.

*The shared arc.* The guide says the companies and the teams at Anthropic that it covers were very different from one another, yet their adoption ran the same way. Claude was connected to real work, one deliverable came back, what worked was encoded as a skill, and the result was bundled and shared.

*Questions for a review.* A leader applying the guide's standard to a Claude Cowork deployment can ask two things: whether every employee is more productive than before, and whether the route to the next rung is clear. Matching plugin sets across the workforce is not part of the test.